Tasks sent to a map-tile stitching agent go nowhere, and its pods won't come up. On a Kubernetes install of self-hosted Claude Managed Agents, look at the log of the sandbox pod's `worker` container. The line `refusing to start: this pod can still reach`, followed by an address, means that a startup check failed: the sandbox could connect to something that should be blocked.

The address points to the likely cause:

- If the network plugin isn't enforcing policies, make it do so for that address's IP version, IPv6 included.
- If a network policy or host firewall rule of your own opens the address, exclude sandboxes from it.
- If it is a node's DNS server, turn off NodeLocal DNSCache or LocalDNS on Azure Kubernetes Service (AKS), and update any `gke.dns` value in `cma-values.yaml` to match.